A product manager is planning a roadmap that depends on a feature in an upcoming Model Context Protocol (MCP) specification version. Her engineers have been guessing when their official SDK will pick it up, and she wonders whether SDK releases are tied to the specification calendar at all.

For Tier-1 SDKs, they are. Release coordination is in scope for the MCP SDK Working Group, which aligns Tier-1 SDK release plans with specification version dates. Tiers come from the SDK Tiering System that the group operates, and a tier carries a required timeline. The purpose of the alignment is that protocol features land in SDKs on the timelines their tier requires. Her first step is to check the published tier of the SDK her team uses, since this coordination concerns Tier-1 release plans. The releases themselves are still made by each SDK's own maintainers.